"This tool requires your approval each time it is used." is the message on certain approval cards in Claude for Outlook, Anthropic's Outlook add-in. It marks an action that always needs the user's approval, so the card carries no "Always allow" button and Claude asks on every use. Sending mail through the Microsoft 365 connector is one such action, and sending Teams messages through that connector is another.